A bakery owner uses the Telegram plugin for Claude Code and wants his business partner to be able to message the bot. The partner writes to it and gets back only a short code.

That is pairing, the plugin's default handling for a direct message from an unknown sender. The bot answers with a 6-character code and drops the message itself. The owner approves the partner by running this in his assistant session, with the code the partner received:

```
/telegram:access pair a4f91c
```

Approval adds the partner to `allowFrom`, the list of permitted user IDs, and sends a confirmation on Telegram. From then on the partner's messages pass through. If a code comes from someone the owner doesn't want, `/telegram:access deny a4f91c` discards it, and that sender is not notified.